A founder who has just raised venture money is building on Claude and asks whether any support exists for API costs and usage limits. The Anthropic Startups Program is the relevant offer, with one condition: it is for startups working with Anthropic's VC (venture capital) partners. As described in Anthropic's guide "The Founder's Playbook: Building an AI-Native Startup," the program provides three things. The first is free API credits. The second is the highest tier of publicly available rate limits. The third is invitations to exclusive founder events and workshops. For this founder, the first thing to check is whether her investor is one of Anthropic's VC partners.